Which bucket settings can Anthropic's maintenance role see on a customer-held Enterprise Frontier Safeguards (EFS) S3 bucket? It can view the location, versioning, lifecycle, encryption, public access block, ownership controls, Object Lock, request payment, replication, metrics and inventory configurations, along with the bucket policy. The access is view-only: the role has no permission to modify any of them. All twelve read actions sit in one statement of the `anthropic-maintenance` policy in Anthropic's CloudFormation template, and that statement is named `ReadBucketConfiguration`.